Tomás owns a coffee cart that takes every sale through Square. At year end he connects Square and expects the payments to his weekend helper to show up in the contractor list.

They won't come through that connection. According to the tax-season-organizer skill in Anthropic's small-business plugin, the Square connector holds no payments to external parties. Square payouts go to the owner's own bank account, and contractor pay is kept in Square Payroll, which the connector does not reach.

The skill tells Claude to name Square in the 1099 prep as a source with nothing to contribute instead of dropping it silently. For Square, the 1099-K note applies to the business's own receipts. More detail is in the skill's `reference/connector-queries.md`.